# When not to use `"drop_block"`

`"drop_block"`, the value of `thinking.block_binding.prefix_mismatch_behavior` that has the Claude API discard invalid thinking blocks (beta header `thinking-binding-controls-2026-08-01`), is the usual quick response to the 400 "bound to a different conversation" error on preserved-thinking models such as `claude-opus-5-6`. Two situations call for a different step. The first is having removed a secret, personal data, or injected text from the history. The second is sending requests that turn thinking off. In either case, remove the thinking by hand.